**Easily confused names in the Zoom Meetings API: a review checklist**

An operation ID is the identifier listed for each method-and-path pair. The Meetings reference in the partner-built Zoom plugin (anthropics/knowledge-work-plugins) contains several IDs and paths that are easy to mistype or mix up.

☐ **Recording settings.** On `/meetings/{meetingId}/recordings/settings`, the GET is called `recordingSettingUpdate` even though it reads settings. The PATCH is `recordingSettingsUpdate`, one letter longer.

☐ **Recording analytics.** `GET /meetings/{meetingId}/recordings/analytics_details` and `GET /meetings/{meetingId}/recordings/analytics_summary` cover meeting or webinar recordings. Their IDs are simply `analytics_details` and `analytics_summary`.

☐ **Recording registrants.** The method changes with the subpath. `/meetings/{meetingId}/recordings/registrants` takes GET to list and POST to create. Its `/questions` subpath takes GET to read registration questions and PATCH to update them. Its `/status` subpath takes PUT to update a registrant's status.

☐ **Group assignment.** `PATCH /devices/{deviceId}/assign_group` assigns a device to a group, and its ID is written `assginGroup`. ZDM group info comes from `GET /devices/groups`.

☐ **Two paths ending in `assignment`.** `PATCH /devices/{deviceId}/assignment` changes device association. `POST /devices/zpa/assignment` assigns a device to a user or common area. ZPA stands for Zoom Phone Appliance.

☐ **General device calls.** `/devices` accepts GET to list and POST to add. `/devices/{deviceId}` accepts GET, PATCH and DELETE to get, change and delete a device.

☐ **Remaining ZPA calls.** Settings by user ID come from `GET /devices/zpa/settings`, and version info from `GET /devices/zpa/zdm_groups/{zdmGroupId}/versions`. `POST /devices/zpa/upgrade` upgrades firmware or the app. `DELETE /devices/zpa/vendors/{vendor}/mac_addresses/{macAddress}` removes a ZPA device identified by vendor and MAC address.